While assembling a Claude add-on by hand, a school IT technician has tucked every folder inside the hidden settings directory, added empty folders for parts he might use someday, and named one folder "Lesson Plans". He wants to check this against the expected arrangement.

The create-cowork-plugin skill in Anthropic's knowledge-work-plugins repository sets four structure rules for a Claude Cowork plugin:

- `.claude-plugin/plugin.json`, the manifest, is always required.
- Component directories such as `skills/` and `agents/` go at the plugin root, not inside `.claude-plugin/`.
- Directories are created only for components the plugin actually uses.
- All directory and file names use kebab-case, meaning lowercase words joined by hyphens.

To comply, the technician moves `skills/` out of `.claude-plugin/` and up to the root, leaving `plugin.json` where it is. He deletes the empty `agents/` directory because his plugin has no subagents, and he renames "Lesson Plans" to `lesson-plans`.